**Q: If I lock down self-hosted Claude Managed Agents sandboxes with `egress.mode: closed` on Kubernetes, won't model calls and MCP servers break? And does it mean nothing can leak?**

No on both counts. The `egress.mode` setting in `cma-values.yaml` restricts only traffic from the sandbox itself, the pod where the agent's shell and file tools run. Model calls and connections to MCP servers are made by your server, which the separate `cma-server` chart installs. Both keep working in `closed`, `gateway`, and `publicInternet`.

For the same reason, the mode doesn't seal off those paths. An agent can still send data through model calls and MCP servers, even when its sandbox is `closed`.